Teachers who want material for England's national curriculum inside a conversation with Claude can find a connector for this in the Claude marketplace. The resources that it supplies cost nothing and are fully sequenced, according to its listing. They come from Oak National Academy, and the connector carries that organisation's name: the Oak National Academy connector.